`/explore-data`, a skill in the data plugin of anthropics/knowledge-work-plugins, categorizes each column of a dataset as one of seven types:

- **Identifier**: unique keys, foreign keys, entity IDs
- **Dimension**: categorical attributes for grouping or filtering, such as status or region
- **Metric**: quantitative values for measurement, such as revenue or duration
- **Temporal**: dates and timestamps
- **Text**: free-form text fields
- **Boolean**: true/false flags
- **Structural**: JSON, arrays, nested structures